**Q: My Rust MCP client was partway through a long multi-step job and printed `[Stopped after 10 tool-use turns]`. Is that an Anthropic API limit I'm stuck with?**

That limit is set in your own code. The Rust client from the Model Context Protocol (MCP) "Build an MCP client" tutorial loops on each query: Claude requests tools, the client runs them through the MCP session, and the results go back to Claude. The loop ends when Claude answers without a tool call or when the query reaches `MAX_TOOL_TURNS`, a constant in the client. The message means your query used up those 10 turns.

For workflows that need more rounds, raise `MAX_TOOL_TURNS`. Keep a cap in place, since the tutorial lists capping tool turns per query among its best practices.